Reachable line counts follow set conventions: the unit is stated a single time, the project's own code is what gets counted, large standard-library or third-party closures are called out on their own, and code beyond the target is left uncounted. That figure is stored per item beside the required configuration (or none), the boundaries the path precedes, the trace and the entry point. Together these form the per-item record in the Early Reachability Audit of Anthropic's Claude Security plugin for Claude Code.